**Recovering when Claude Code does not start in VS Code**

A missing program or wrapper can keep Claude Code from starting in VS Code, and from December 3, 2026 the error named the fix for that case. Two related changes shipped with it: more failures came with Try again, and the keyboard went back to the message box. Claude Code 2.1.336 made all three improvements to the VS Code extension's error banner for a failed start.